Capability uplift skills are one of the two categories into which, according to Anthropic, Agent Skills generally fall. A skill of this kind helps Claude do something that the base model either can't do or can't do consistently. It works by encoding techniques and patterns that produce better output than prompting alone. Anthropic points to its own document creation skills as good examples. The other category is encoded preference skills.